**I inherited an old internal tool that calls Claude through a 0.x version of the `anthropic` library on Python 3.8. What should I check before modernizing it?**

Two things. First, the interpreter: the Anthropic Python SDK needs Python 3.10 or later, so 3.8 falls short and has to be upgraded. Second, the SDK version jump: moving from a 0.x release to v1 brings breaking changes, so don't assume the existing code runs unchanged. The v1 migration guide lists those changes. You'll find it as `MIGRATION.md` in the `anthropics/anthropic-sdk-python` repository on GitHub, at https://github.com/anthropics/anthropic-sdk-python/blob/main/MIGRATION.md. Go through that list against the tool's Claude API calls as part of the upgrade.